Before a Zoom Meeting SDK bot starts any kind of recording, it can ask the recording controller (`ctrl` below) whether that kind is possible and proceed only on `SDKERR_SUCCESS`. The raw case looks like this:

```cpp
if (ctrl->CanStartRawRecording() == SDKERR_SUCCESS) {
    SDKError err = ctrl->StartRawRecording();
    if (err == SDKERR_SUCCESS) {
        cout << "[RECORDING] Using raw recording" << endl;
        return;
    }
}
```

Likewise, `CanStartRecording(true)` precedes `StartRecording()`, which receives a timestamp and a local file path, and `CanStartCloudRecording()` precedes `StartCloudRecording()`. The Zoom plugin in anthropics/knowledge-work-plugins shows this pattern for Linux bots in `startRecordingWithFallback`.